Weekly figures in a Common Room team report may add up to more than the number for the full window. The manager-report skill of the partner-built Common Room plugin explains why: the `records` metric tallies a record once for each rep in each period, so a record worked in several weeks appears in several rows. A similar effect applies across people. A team total is the sum of per-rep values, which means one contact handled by two reps contributes two.